**Q: Inner TLS vs outer mTLS in MCP tunnels. Endpoints and purpose of each?**

They cover different spans and different threats in an MCP tunnel on Claude Platform (research preview).

| Layer | Runs between | Threat it addresses |
| --- | --- | --- |
| Outer mTLS, with IP validation | Anthropic and the transport provider | Unauthorized clients getting to the tunnel |
| Inner TLS | Anthropic's back end and your proxy | The transport provider, or any network intermediary, inspecting payloads |

The transport provider is Cloudflare, and the proxy is Anthropic's routing component that runs in your network. Put briefly, the outer layer controls who reaches the tunnel, while the inner layer keeps payloads private along the way. OAuth on each MCP server is a third, independent layer.